Notion's agent orchestration is built on Claude Managed Agents, Anthropic's suite of composable APIs for building and deploying cloud-hosted agents at scale. It lets teams delegate real work, from coding to client deliverables, directly from their task boards. According to Anthropic's case study, a team can kick off 30+ concurrent agent tasks from a single task board, and the results are routed to the right people for review.